Before a non-lawyer sends an assertion letter, files a takedown, files a mark or makes a clearance call with the ip-legal plugin, the plugin stops to ask whether an attorney has reviewed the step, and it puts together a short brief so the attorney conversation is fast. Its outputs for such users come as research for attorney review, not go/no-go verdicts, though no feature is withheld. Non-lawyers hear about these two changes a single time, during the `cold-start-interview` skill in Anthropic's claude-for-legal repository, instead of on each output.